**The agent refused a request, so I figured the runtime charges stopped there. They didn't. What's still accruing?**

Probably its scripts. In a Claude Managed Agents session with async tools, a refusal or an error can stop the agent but leave open the scripts it started. Runtime accrues while they work, and can also accrue while the server has paused them because the agent has a lot of unread output. Send a `user.interrupt` to end them.

The general rule follows session status. Runtime accrues whenever the session is `running`, including while the agent only waits for a script or for a call that the server runs. A call that waits on you accrues no runtime once nothing else runs and the session is idle.